A genealogy assistant stacks its summaries like chapters, oldest on top, and the first request holding two of them fails with a 400. The Claude API's on-demand compaction (beta `compact-2026-09-04`) allows one `compaction` block per request, and that block stays first on every later request.

For a second round, send the `compaction` field on a request whose messages start with the current block. Once the new block arrives, send only that one. A Python sketch of the rotation:

```python
sent = list(history)  # messages of a request already sent; starts with the current block
body = {**settings, "messages": sent, "compaction": {"type": "summarize"}}
# after new_block arrives:
history = [{"role": "assistant", "content": [new_block]}] + history[len(sent):]
```

Here `settings` holds the conversation's model, `system`, `tools`, `thinking` and a sufficient `max_tokens`. The older block leaves with the messages in `sent`.